**Test users only** is the fixed value of the **Who can link** setting for any Linked billing app (Claude Platform OAuth, beta) that isn't live. You can't change it until the app goes live. During that time, an organization can be linked only by someone on the app's **Test users** list, and each app keeps a separate list. Anyone else is refused at the approval page. If that person returns to your app, the app receives `access_denied`.